Every file listed by the Claude API's beta Files API is described by six core values. The name it was uploaded under, 1 to 500 characters long, is `filename`. Its MIME type, 1 to 255 characters long, is `mime_type`. Its byte count is `size_bytes`, and its creation time, an RFC 3339 datetime string, is `created_at`. The constant `"file"` sits in `type`. The unique identifier is `id`, and code shouldn't depend on its format or length, since both may change. Together they form part of the `BetaFileMetadata` objects that `GET /v1/files` (List Files) returns.